A call-centre team lead fields constant requests to swap shifts, change weekly days off or leave early, and wants to know which of them Claude could file in Darwinbox. The Darwinbox MCP server's listed leave, attendance and shift tools include:

```
darwinbox_apply_leave_encashment
darwinbox_apply_optional_holiday
darwinbox_apply_short_leave
darwinbox_apply_work_from_home
darwinbox_apply_outduty
darwinbox_apply_shift_change
darwinbox_apply_shift_change_regularize
darwinbox_apply_shift_swap
darwinbox_apply_weeklyoff_change
darwinbox_apply_assign_shift_weeklyoff
```

By name, a swap matches `darwinbox_apply_shift_swap`, a different weekly day off matches `darwinbox_apply_weeklyoff_change`, and short time away matches `darwinbox_apply_short_leave`. Whether an agent sees a given tool depends on the modules and tool visibility configuration the organization has enabled for them. Before any write action is filed, Claude shows the details and asks for confirmation.